Getting Anthropic's DCF, LBO, 3-statement and comps agent running as a Claude Managed Agent requires an Anthropic API key and the URLs of two MCP (Model Context Protocol) connectors, CapIQ and Daloopa. With those values exported in the shell, the repository's `deploy-managed-agent.sh` script, called by relative path from the template's directory, deploys the Model Builder template of anthropics/financial-services:

```bash
export ANTHROPIC_API_KEY=sk-ant-...
export CAPIQ_MCP_URL=... DALOOPA_MCP_URL=...
../../scripts/deploy-managed-agent.sh model-builder
```